Reviewing a pull request for a Java parking-garage billing service, a senior engineer asks a simple question: when the shape we ask Claude to return is wrong, who notices, our process or the server?

With structured outputs in the Claude Java SDK, there are two separate checks on the JSON schema derived from the class. Local validation belongs to the SDK. It runs as part of `outputConfig(Class<T>)` and needs no request to be sent. Remote validation belongs to the Claude API, which examines the schema when the request arrives.

The local one can be disabled by passing `JsonSchemaLocalValidation.NO` as a second argument to `outputConfig`, an option meant for compatibility issues. Doing so affects just the SDK's check; the API validates the schema it receives. The two can disagree: an outdated SDK version might reject locally a schema that remote validation accepts.